**Choosing a Zoom Meeting SDK for Linux example by goal**

A developer new to the Zoom Meeting SDK for Linux who only wants to join a meeting is directed by the Zoom plugin's guide to begin with SkeletonExample. For in-meeting chat, the example to read is ChatExample. Managing breakout rooms is covered by BreakoutExample. Anyone who wants to see every feature together in one complete demo should open AllInOneExample.